Customers of a flat-pack furniture shop chat with an assembly helper, and the developer currently attaches the same wardrobe manual to every question. The helper runs on a self-hosted Claude Managed Agents server, and the repeated sending feels wasteful.

The Files API covers this. A client uploads an image or a document one time, and from then on any message can show it to the agent by its ID. The manual goes up once, and each later question refers to that ID.

Two conditions apply on a self-hosted server. The Files API is in preview there, and it is switched off until the operator provides a file store, the place that holds file contents. The store is a bucket or, when the servers are on one host, a directory. Clients also add the `self-hosted-files-2026-12-09` beta, which they send only to their own server.